**Q: Can I just answer the Legal Builder Hub freshness-reminder question with something like "about half a year, longer for templates"?**

No. The legal-builder-hub cold-start-interview skill tells Claude to reject free-form prose and ask again. The question sets how long reference material bundled in a community skill is trusted before you are reminded to verify it, and every answer has to take the form `N days`, `N months` or `N years`, where N is a positive integer of 120 or less. So `6 months` passes and your phrasing does not.

You have two ways to respond. Give one number, and it applies to regulatory content while the other categories keep their defaults. Or give a separate answer for each content category.